A release engineer, Dmitri, is writing a Claude Code slash command that summarises repository changes. It needs the shell, but he only wants it running version-control commands, nothing else.

The `allowed-tools` frontmatter field supports this through a command filter placed in parentheses after Bash. The plugin-dev plugin's frontmatter reference shows these patterns:

```yaml
allowed-tools: Bash(git:*)           # Only git commands
allowed-tools: Bash(npm:*)           # Only npm commands
allowed-tools: Bash(docker:*)        # Only docker commands
```

Each line is an alternative for a different command. Filters can be narrower still, naming a subcommand. Because Dmitri's summary needs only status and diff output, he can write:

```yaml
allowed-tools: Bash(git status:*), Bash(git diff:*)
```

At the opposite extreme, `allowed-tools: "*"` allows all tools. The reference marks that value as not recommended.